**I'm new to plugins in Claude Code. Is there a list of commands I should learn before I start using Hostinger Connector?**

There isn't one to learn. According to its listing in the Claude marketplace, the Hostinger Connector plugin has no commands to memorize. You describe what you want, and Claude picks the right tool or deployment skill. The listing suggests four prompts to try:

- "deploy my static site to Hostinger"
- "deploy this Next.js app to example.com"
- "create an A record pointing example.com to 1.2.3.4"
- "show VPS metrics for the last 24 hours"

The first two are deployments, the third edits a DNS record, and the last one asks for VPS monitoring data.